**Q: As an org admin I want Claude API keys tied to a specific person or bot, and dead once that person leaves. Are workspace keys my only option?**

Not since August 27, 2026. The Claude Console lets you create personal keys and service account keys. A personal key acts as you, and a service account key acts as a service account, each with that account's permissions. The first stops working when you leave the organization, and the second stops when the service account is archived.

Because each key maps to an account, admins can more easily track usage per account and make sure key usage is legitimate. Your workspace API keys are still supported as a legacy option.